**Scheduled tasks that run without the server's restrictions**

Reviewing an outage, IT administrator Aiko notices that scheduled tasks in Claude Desktop ran anyway, without the connectors and limits that her team distributes centrally.

Those settings come from a bootstrap server, the HTTPS endpoint that returns each user's configuration. On Claude Desktop 3.6556.1 or later, if the server is unreachable at launch and the device's own configuration sets a complete inference connection, due tasks run with that connection. They lack the connectors, restrictions, and other settings that only the server sends. To keep a restriction on these runs, Aiko must also set it in the device's configuration.

Claude Desktop 20.12914.0 or later first waits for three failed tries to reach the server, about two minutes; earlier versions don't wait. On 20.24353.0 or later, a device whose connection differs from the server's doesn't run the tasks until the server supplies a valid connection.